**The uncovered `account` then `returns` chain**

A sequence that appears in the Tamberwick Home example's synthetic production traces, the `account` subagent followed by `returns`, went untested in the run of 2026-10-08 because no eval task exercised it. Nothing flagged the gap at the time. Later, t13 was written to cover the sequence, and six further tasks were added to watch for other breakage. The single-agent-loop-kit (`anthropics/single-agent-loop-kit`) now looks for gaps of this kind with `chain_coverage.py`.